**Why skills can be unavailable in a Claude organization**

Skills in Claude depend on code execution, so an organization that has code execution disabled has no skills available. Before provisioning any skill, an owner on a Team or Enterprise plan should open Organization settings > Plugins & skills, select the "Policy" tab, and check two switches. Both "Skills" and "Cloud code execution and file creation" have to be turned on.